# How to cross-check Gusto payroll against the ledger

Step 5a of the month-end-prep skill, in Anthropic's Small Business plugin, reads a month's payroll totals and checks them against the ledger's payroll expense. Gusto and QuickBooks Payroll are peers for this step, and the skill uses whichever is connected. These are the steps when it is Gusto.

1. **Read the payroll runs.** Call `list_payrolls` with `include=totals` and filter on `check_date` within the month. The list may also carry `pay_period.start_date` and `end_date`. The fields used are `totals.gross_pay`, `totals.employer_taxes`, `totals.employee_taxes`, `totals.net_pay` and `check_date`.
2. **Drop unprocessed runs.** Only processed payrolls count. An unprocessed run is a plan, not a payment, and it belongs to the `payroll-prep` skill.
3. **Read contractor payments.** Call `list_contractor_payments` with `start_date` and `end_date` set to the first and last day of the month and with `group_by_date=true`. Use `total.wages` and `total.reimbursements`.
4. **Note the contractor limit.** These payments cover US contractors only. Say so in the footnote when the row is non-zero, and when the business pays international contractors, say that this is absent.
5. **Run the cross-check.** Add net pay, employer taxes and contractor wages, then compare the sum to the ledger's payroll expense lines for the month.
6. **Report totals only.** Employee names, rates, hours, deductions, home addresses and any per-person amount never enter the close packet, the document forwarded to accountants and lenders. The connector returns those details, but the close does not need them and does not reproduce them.